Triage, research, reply writing, escalation and knowledge base upkeep each get a dedicated skill in a plugin that Anthropic publishes for support teams. Sorting tickets falls to `ticket-triage`, investigating questions to `customer-research`, writing to customers to `response-drafting`, raising issues to `escalation`, and article standards and maintenance to `knowledge-management`. These five skills ship in the Customer Support plugin, part of the knowledge-work-plugins repository on GitHub.